Signing in with Claude is a Beta Service, meaning prerelease software. It is provided under the customer's agreement with Anthropic, such as the Commercial Terms of Service, and under the Service Specific Terms. While the beta lasts, its endpoints, parameters, and behavior can change, and the feature might not be suitable for production use.